An integration engineer needed to connect a vendor's API to an app on the CrowdStrike Falcon platform, but the vendor published its API description only in the Swagger 2.0 format. She wondered whether she would have to convert the file herself before Claude could import it.

She does not have to. The CrowdStrike Falcon Foundry plugin converts Swagger 2.0 specs to OpenAPI 3.0 automatically, and it does so with this command:

```
npx swagger2openapi
```

Two conditions come with the conversion. Node.js is required, and the step makes a network call to the npm registry. Before she asks Claude to build the integration, she should confirm that Node.js is installed on her machine and that the npm registry is reachable from it.